The administrator of a shared cloud account finds an extra private network that nobody meant to create, just after a colleague deployed an agent demo. The demo is Anthropic's archived Long-Horizon Coding Agent Demo (riv2025-long-horizon-coding-agent-demo) from AWS re:Invent 2025, and the network is a VPC, or virtual private cloud.

Its onboarding guide warns that a CDK deploy without `vpcId` creates a new VPC. That matters, the guide says, because the AWS account has a VPC limit, and an accidental VPC is annoying to clean up. There are two ways to avoid it. One is to always pass this option on the CDK deploy:

```bash
-c vpcId=<YOUR_VPC_ID>
```

The other is to set `VPC_ID` in `Makefile.local` and run `make deploy-infra`, which passes the value automatically. `Makefile.local` is created by copying `Makefile.local.example`.